To check her work quickly, Ingrid ran `claude -p` with a request that made Claude call her testing CLI. The CLI writes a `<claude-code-hint />` tag to stderr to recommend her official-marketplace plugin, yet no install prompt came up, and she started searching her code for a bug.

Her code may be fine. Claude Code shows the plugin hint prompt only in interactive terminal sessions. In a `claude -p` run, the tag is stripped and nothing is offered to the user. The same holds when a subagent runs the command and when the tag appears in the output of a hook command.

Ingrid should start Claude Code interactively in a terminal and have the main session run her CLI. The prompt still depends on further checks, such as analytics being on and the plugin not already being installed.